A computer science teacher is preparing a lesson on how AI companies release powerful models to the public. One student has already asked whether the version anyone can buy comes with any named protective mechanism, or whether "made safe" is only a description.

Claude Fable 5 gives the class a concrete case. Anthropic's changelog entry for the model says that "Fable 5 runs safety classifiers." Anthropic describes Fable 5 (`claude-fable-5`) as a Mythos-class model that it made safe for general use.

The teacher should attach the statement to the right model. The same entry introduces Claude Mythos 5, the same underlying model with safeguards lifted in specific areas for Project Glasswing participants. It lists the 1M token context window and always-on adaptive thinking for both models, and it names Fable 5 as the one running safety classifiers.